**Q: I've written plenty of Express backends and only care about how Simple Chat App (from anthropics/claude-agent-sdk-demos) hooks up the agent. Which server files should I read?**

Start with `ai-client.ts`, the wrapper around the Claude Agent SDK. It is one of five files in the demo's `server/` directory:

```
server/
├── server.ts
├── ai-client.ts
├── session.ts
├── chat-store.ts
└── types.ts
```

The Express server lives in `server.ts` and covers both the REST API and the WebSocket. Chat session management is in `session.ts`, and `chat-store.ts` implements the in-memory chat storage. The TypeScript types are defined in `types.ts`.